**Our output caps were carefully tuned on Claude Sonnet 4.6 over months. Can I carry the `max_tokens` numbers straight over to Claude Sonnet 5?**

Copying them unchanged is risky, for two separate reasons.

First, thinking. Claude Sonnet 5 has adaptive thinking on by default, whereas Claude Sonnet 4.6 ran requests lacking a `thinking` field without it. Those thinking tokens count against `max_tokens`, a hard limit covering thinking plus response text.

Second, tokenization. Claude Sonnet 5 uses a new tokenizer that yields approximately 30 percent more tokens for the same text, so equivalent output may be truncated under the old limit. Treat 30 percent as a rough figure, not a conversion formula: the actual increase depends on your content and workload shape, so recheck each limit against real traffic.